An arts council coordinator likes the three-bar budget comparison Claude drew in his chat and wants the board to see it. His plan was to rebuild it by hand in his slide software, though he would also like to answer questions by clicking through the cases during the meeting.

Claude offers a route for each purpose. For the board deck, he hovers over the chart, which brings up options to copy the comparison as an image. For the meeting itself, he asks Claude to turn the chart into an artifact, a version he can pull up live and use to click through the scenarios with the board watching. The image serves the slides, and the artifact serves the live walkthrough.